Capital letters, spaces and underscores are all ruled out when labeling a Skill for Claude, since only lowercase letters, numbers and hyphens are permitted. `Analyzing_Spreadsheets` would therefore have to become `analyzing-spreadsheets`. The label also stops at 64 characters, excludes XML tags, and cannot include `claude` or `anthropic`, which are reserved words. These constraints apply to the required `name` field in the YAML frontmatter of an Agent Skill's `SKILL.md`.